Thinking may start appearing after a C# application switches from Claude Opus 4.8 to Claude Opus 5, even though nobody touched the thinking configuration. The cause is a changed default. Opus 4.8 and Opus 4.7 did not think when the request was silent on the subject, whereas Claude Opus 5 treats that silence as a request for adaptive thinking, where it chooses when and how much to think. In Anthropic C# SDK terms, an unset `Thinking` on Claude Opus 5 equals `ThinkingConfigAdaptive`.